When developers in a Claude Console organization sign in to Claude Code without an API key, their usage still appears in the Console's reporting. To find it, open either the Cost page or the Usage page and look at the entry labeled **No API key**, which includes that Claude Code usage.